Writers using a screenplay app paste a scene into a chat box, get a revision from Claude, and paste it back over the original. Lines get lost in the shuffle, and the team wants Claude to work on the script files directly.

When Claude needs to read or edit files, the Claude API's text editor tool is the fit. It lets Claude view, create and edit files. The tool is client-side: Anthropic defines its name and schema, and each action goes through the developer's implementation, so the app's own code opens the scene file and saves the change.

The team has a starting point for that code, since Anthropic provides a reference implementation of the text editor tool. The bash tool, should they later want Claude to run shell commands, comes with a reference implementation too.